A hotel is putting a tablet in its lobby so guests can walk up and video-call the concierge, one after another all day, with only a few buttons on screen. The developer wants every guest's call to begin and end the same way. The React Native Meeting SDK reference in the partner-built Zoom plugin, part of Anthropic's knowledge-work-plugins repository, describes this as a kiosk-style controlled join flow.

It has three parts. The app runs in a constrained device mode. Meeting controls are reduced through meeting flags and settings. And on each session the app enforces a deterministic sequence:

```
init -> join -> cleanup
```

For the lobby tablet, that means every guest's session initializes, joins the meeting, and cleans up in that fixed order.